# Worked example: sizing a batch launch on Claude Managed Agents

A team wants to start 900 sessions on Claude Managed Agents (beta, header `managed-agents-2026-04-01`). For each session it plans one stream request to follow events and one retrieve request to check state. How quickly can the launch go under the endpoint rate limits?

**Sort the requests.** Managed Agents limits create endpoints and read endpoints separately. The 900 session creations are create requests. The 900 retrieves are reads, and the 900 stream requests are reads too, because streaming belongs to the read category along with retrieve and list.

**Time the creates.** Create endpoints accept 300 requests per minute for an organization. Dividing 900 by 300 gives three minutes of create allowance, assuming nothing else in the organization is creating agents, environments or sessions during that time.

**Check the reads.** With the launch spread over three minutes, each minute adds 300 sessions, and so 300 stream requests and 300 retrieves. That totals 600 reads per minute, half of the 1,200 per minute allowed for read endpoints. Creates are the tighter constraint here.

**Account for other traffic.** The limits belong to the organization, so a second service in the same organization that lists sessions 700 times a minute would bring the read total to 1,300, over the limit.

**Look beyond the endpoints.** Three minutes is a floor set by the create limit alone. The organization's spend limits and usage-tier rate limits apply on top, so the team checks those before scheduling the run.